Work that splits into independent subtasks can be handed off while Claude Fable 5 continues with its own part. A prompt should say clearly when such delegation is appropriate, and it can tell the model to step in if a helper drifts off track or lacks relevant context. Compared with earlier models, Claude Fable 5 is readier to launch these helpers, called parallel subagents, and frequent use of them is recommended.